# Worked Example: Asking an MCP Server for the Weather

This example follows one tool call under version 2026-07-28 of the Model Context Protocol (MCP). A client named `ExampleClient` wants a server to run its `get_weather` tool for New York, so it sends `tools/call`, the JSON-RPC method for invoking a server's tool.

```json
{
  "jsonrpc": "2.0",
  "id": "call-tool-example",
  "method": "tools/call",
  "params": {
    "_meta": {
      "io.modelcontextprotocol/protocolVersion": "2026-07-28",
      "io.modelcontextprotocol/clientInfo": {
        "name": "ExampleClient",
        "version": "1.0.0"
      },
      "io.modelcontextprotocol/clientCapabilities": {}
    },
    "name": "get_weather",
    "arguments": {
      "location": "New York"
    }
  }
}
```

This message is a `CallToolRequest`. None of its top-level fields can be dropped: `jsonrpc`, `id`, `method` and `params` are all required. The `id` is a `RequestId`, and `params` is a `CallToolRequestParams`.

The server runs the tool and replies with plain text:

```json
{
  "jsonrpc": "2.0",
  "id": "call-tool-example",
  "result": {
    "resultType": "complete",
    "content": [
      {
        "type": "text",
        "text": "Current weather in New York:\nTemperature: 72°F\nConditions: Partly cloudy"
      }
    ],
    "isError": false
  }
}
```

Three details are worth reading closely. First, the reply repeats `"call-tool-example"`, the same `id` that the request carried. Second, the whole message is a `CallToolResultResponse`, the type for a successful response, with the fields `jsonrpc`, `id` and `result`. In this run `result` is a `CallToolResult`, but the type also allows an `InputRequiredResult` in that position.

Third, `"isError": false` states that the call did not end in an error. The server could have left that line out with no change in meaning, because `isError` is an optional boolean and a missing value is taken as false, which marks the call as successful.